Troubleshooting a host that stays blocked in Claude Tag despite an allowing domain entry begins with a question in the Slack thread: how did Claude try to reach it? The answer shows which setting controls the request. Domain entries apply to traffic sent through Agent Proxy. When the session runs in an Anthropic-hosted environment and Claude opened the page with its built-in fetch tool, the environment's network access setting decides the result, and the domain entry plays no part.